**Pairing each security warning with a fix**

A warning that cookie handling is insecure should arrive with a remedy, such as "Use httpOnly and secure flags with SameSite=Strict configuration." A report that a SQL query is open to injection should include the parameterized version of that query. Anthropic gives these two examples when it recommends that teams require specific, tested fixes from Claude Code and not flags alone. In "Scaling agentic coding across your organization", the practices are named secure alternative suggestions and automated vulnerability remediation.